**Labeling an external key config for people to read**

An external key config in the Claude API (beta) can carry a readable label in addition to its ID. The label may run from 1 to 255 characters, so an empty string falls below the minimum. Supplying one is not required, and a config created without it comes back with null in that field. On a `POST /v1/organizations/external_keys` request (Create External Key), this label is the `display_name` parameter.